Adapting Step 4 of the Claude Code Migration Kit to a particular migration takes four values. Two describe the project: the command that builds it, written `[build command]`, and the target's module granularity, written `[module]`. The other two name models, `[fixer model]` for the agents that write patches and `[reviewer model]` for those that review them, and both come from the Model plan approved at the feasibility gate. These four placeholders belong to the kit's survey build prompt, `prompts/05-survey-build.md`.